The Website Generator MCP is how the Website Generator by B12 listing in the Claude marketplace refers to B12's website-building offering. According to that listing, it lets a user create "a professional, engaging, and user-friendly website or web app in seconds using AI." Both the description of the result and the timing of seconds are the listing's own claims about what the product delivers.